`user.interrupt` stops the agent's turn in a Claude Managed Agents (beta) session, and it changes how you read the idles that follow. An `end_turn` idle caused by your interrupt is no evidence that the session's workflow runs (executions of agent-written programs that run many agents) have produced finished work. From the interrupt onward, disregard `session.status_idle` events for completion purposes until you send a `user.message` or a `user.define_outcome`. Only an idle that comes after that event counts, and every run must also have ended.